**We're moving a long-document job from Opus to Sonnet. I assume we lose context window in the switch, so how much should we trim?**

No trimming is needed for token limits. The four current Claude Sonnet models each offer a 1M-token context window and up to 128K output tokens, exactly what the current Claude Opus models provide. An input that fits `claude-opus-5-6` by those limits is measured against the same 1M and 128K figures on Sonnet.

Your options on the Claude API, all Active, are Claude Sonnet 4.6 (`claude-sonnet-4-6`), Claude Sonnet 5 (`claude-sonnet-5`), Claude Sonnet 5.5 (`claude-sonnet-5-5`) and Claude Sonnet 5.6 (`claude-sonnet-5-6`). For live numbers, retrieve the model from the Models API and read `max_input_tokens` for the context window and `max_tokens` for the output cap.